Before parsing a result object, a Model Context Protocol (MCP) client needs to know which type of result it has received. Protocol version 2026-07-28 supplies this through a string field that servers implementing that version MUST include. The field is defined on `Result` and inherited by `InputRequiredResult`, the result that a server sends when it needs additional input. Its name is `resultType`.